"Too much" context can bias Claude, according to the Claude Academy course AI Fluency for Scientists (beta). Claude gives weight to every detail included, so results can get too narrow. The course's example is: "I'm a third-year postdoc in an academic lab and my work focuses on why ER-positive breast tumors stop responding to tamoxifen, using 12 patient-derived organoid lines imaged every 6 hours on a spinning-disk confocal and segmented in CellProfiler, which is slow, so I think deep-learning segmentation is where AI would help most."